Writing SQL that rests on real metadata is one of the tasks that a plugin in the Claude marketplace is built to support. The same plugin covers three related jobs: catalog search, lineage tracing, and data quality checks. All four go through an MCP server, namely the DataHub Cloud MCP server. The plugin that offers them is called DataHub Cloud, and its page on claude.com carries an "Add to Claude" link.